# Decision guide: what does your rollback target support?

Workload authorization grants (WAG) are a beta part of agent identity in self-hosted Claude Managed Agents. With `agent_identity.wag` configured, the server signs a grant for an agent and exchanges it at an authorization server for an OAuth access token to an MCP server. When you roll back an upgrade, the release you return to determines several of your actions.

| Target release | Behavior | Action |
|---|---|---|
| 0.17 or earlier | Has no grants. Startup fails if `agent_identity.wag` is set. | Leave `agent_identity.wag` unset. |
| 0.17 or earlier | Refuses the `self-hosted-2026-12-01` beta on environment and skill requests. | Have clients drop that beta. |
| Lacks `client_id` under `agent_identity.wag` | Startup fails if `client_id` is set. | Leave `client_id` unset. |
| Has grants | Supports `wag` credentials in vaults. | Set `agent_identity.wag`, then replace each missing or changed credential. |

**Two questions settle the row.** First, is the target 0.17 or earlier? If so, both of the first two rows apply. Second, if the target has grants, does it know `client_id`? A grant-capable release without that field matches the last two rows together: `agent_identity.wag` is set, and `client_id` is left out.

**Replacing a credential** follows the same steps as giving an agent access the first time. Declare the MCP server on the agent, have the authorization server allow the agent's ID, add a `wag` credential to a vault, and check that the scope or tenant you sent appears in the response.

**One rule ignores the version.** Whichever release you choose, its `agent_identity.direct.audiences` must not contain any authorization server's issuer URL or token endpoint. With either one listed, an MCP server could offer an agent token there as a grant.